**Can the agent edit my uploaded spreadsheet in place?**

*I want a Claude Managed Agents session to clean up a CSV that I attached. My plan was to have it overwrite the original where it sits.*

That plan won't work, because files attached to a Managed Agents (beta) session as `file` resources are mounted read-only. The agent can read `/mnt/session/uploads/data.csv`, but a modified version has to be written to a new path.

The agent's working directory defaults to `/workspace`, which is a different place from the uploads folder. If you want to download the cleaned file afterwards from a cloud sandbox, ask the agent to save it under `/mnt/session/outputs/`, for example as `/mnt/session/outputs/data_clean.csv`. The Files API captures files written there.